`tags[0]`, the first tag on each eval case, is the stratification key for a hillclimb's train/test split. A hillclimb is iterative improvement of a Claude API application against eval scores, with test cases held out. Draw the split at random, stratified by `tags[0]`, so that train and test represent the same population. Baseline score must never decide which side a case lands on. The analyzer, which studies results and proposes fixes, remains free to focus on failures within the train slice.